**I understand that I have to track chat history myself with the Anthropic API, but in what order do the steps happen? I keep getting confused about where Claude's reply goes.**

A multi-turn conversation with Claude through the Anthropic API follows four steps:

1. Send your initial user message to Claude.
2. Take Claude's response and add it to your message list as an assistant message.
3. Add your follow-up question to the list as another user message.
4. Send the entire conversation history to Claude.

Claude's reply therefore goes into the list at step 2, after the question it answers and before the follow-up. The API stores no messages between requests, so if you skip step 2, Claude's earlier answer is missing from the context of the next call.